What identifies a stored secret in a Claude Managed Agents (beta) vault, the credential store that Anthropic manages? For a token that authenticates to an MCP server, it is the server's URL, so a Notion token is filed under `https://mcp.notion.com/mcp`. For a secret that a CLI or SDK reads from an environment variable, it is the variable's name, supplied as `secret_name`. Either key is set when you add the credential with the SDK method `client.beta.vaults.credentials.create(...)`.